Three hosts at a language-school network run the software that connects Claude to a class-scheduling MCP server. One was rebuilt recently, and nobody can say whether all three run the same build. The team's tracking method is a spreadsheet of install dates.

Releases for MCP tunnels in Claude Enterprise have versions and digests, and Claude Platform's "Releases" reference lists them. Recording the version and digest for each host, instead of a date, gives the team something exact to compare. If a host needs a newer release, the "Migration" topic covers upgrading one.

The host count matters during that work. Each pod or host that runs the tunnel stack counts as a tunnel client, and a tunnel accepts 4 at a time. Three is the most to run across all clusters and hosts, because a change can add one.